Server-side fallback, the Claude API beta that retries refused requests on another model, makes an exception during streaming tool calls. A refusal that happens while a tool-use block is open in a stream isn't retried, so the response stays a refusal. The caller has to send the retry and should redeem the fallback credit when doing so.